**`"$defaults"` in a managed `autoMode.environment` list**

`"$defaults"` is the entry that keeps a managed `autoMode.environment` list from replacing the built-in entries. Claude Code 2.1.326 (November 16, 2026) changed a managed list that lacks it to replace every built-in entry in Claude Desktop and Agent SDK apps too. Administrators with such a list should add `"$defaults"` or copy the sensitive-target entries into it.